Whenever a writer renames a character, a screenwriting app goes back through the whole chat and replaces the old name in past messages. The app builds the `messages` array itself, and after moving to Claude Fable 5.2 it sees 400 errors following a rename.

On Claude Fable 5.2, changing earlier content invalidates the thinking blocks that come after it. Editing past messages does this, and so does rebuilding `system` or `tools`, or compacting on the client between requests. Sending an invalidated block back returns a 400 error, unless `prefix_mismatch_behavior` is `"drop_block"`, in which case the API drops the block.

The remedy is an append-only history: old turns stay as they were, and the rename goes in as a new message. To find other hidden edits, the developer tests the code against `claude-fable-5-2` and fixes every `prefix_binding_mismatch` entry that shows up.